**`RefreshMcpTools` in the TypeScript Agent SDK**

`RefreshMcpTools` re-queries the tool list of connected MCP (Model Context Protocol) servers and applies any changes. The optional `server` field restricts the refresh to one server, and omitting it refreshes all connected servers.

```typescript
type RefreshMcpToolsInput = {
  server?: string;
};
```

The types are exported, but Claude Code registers the tool only when `CLAUDE_CODE_ENABLE_REFRESH_MCP_TOOLS=1` is set in the `env` option, and only in sessions with at least one MCP server. It requires Claude Code v2.1.211 or later.